**`403` after changing the MCP Inspector container's published port**

Connects that fail with `403` after publishing the MCP Inspector container on another port point to an origin mismatch. A mapping such as `-p 127.0.0.1:8080:6274` puts the browser at `http://localhost:8080` while the container still listens on `6274`. One fix uses the same port number inside and out:

```
-e CLIENT_PORT=8080 -p 127.0.0.1:8080:8080
```

The other keeps the remapping and tells the Inspector which origins to accept through `ALLOWED_ORIGINS`:

```
-e ALLOWED_ORIGINS=http://localhost:8080,http://127.0.0.1:8080
```